**Printing the `projects/.../cryptoKeys/...` path that Claude asks for**

Adding a Google Cloud KMS key in Claude for customer-managed encryption keys (CMEK) calls for a path shaped like `projects/<your-project-id>/locations/<region>/keyRings/<your-keyring-name>/cryptoKeys/<your-key-name>`. This is the key's full resource name, and a terminal user can have gcloud print it without assembling it by hand. For a key in `us-east5`, `gcloud kms keys describe` does the job:

```bash
gcloud kms keys describe <your-key-name> \
  --project=<your-project-id> \
  --location=us-east5 \
  --keyring=<your-keyring-name> \
  --format="value(name)"
```